**Does the "no tools" summary prompt work in message threads?**

*I assumed the compaction `instructions` fix applies everywhere. We've moved to message threads on the Claude API, so can I carry over my "do not call any tools" prompt?*

Not through `instructions`: a message thread doesn't accept that parameter. For background, threshold compaction is the beta feature that summarizes older context once input tokens hit a trigger. When `tools` are defined, the summarization step can end in a tool call, leaving a `compaction` block with `content: null`. On ordinary Messages API requests, the remedy is a custom `instructions` prompt telling the model to respond with text only. A thread can't take that custom prompt this way, so the remedy doesn't transfer. Anthropic's thread guidance covers the case under "When a thread gets no summary."